**Stating TypeScript style rules in a single line**

A freelance developer named Wen keeps repeating the same review comments on a client's TypeScript service: compiler checks are too loose, export styles are mixed, and incoming data goes unchecked. She wonders how briefly such expectations can be written for a coding agent.

The sample `backend-conventions` skill in the GitHub repository anthropics/terraform-provider-anthropic does it in one bullet. A skill here is a `SKILL.md` file of instructions, and this one belongs to the `coding-agent` example for Claude Managed Agents:

```markdown
- TypeScript: strict mode, no default exports, zod at every trust boundary.
```

The line gives the agent three rules: write TypeScript in strict mode, use no default exports, and use zod at every trust boundary. The skill's description says to apply its rules "to every change and review", so the three rules cover both writing code and checking it.